**Q: Half our workloads run through AWS and we're piloting Google Cloud. Will a Safety Cases integration carry over, and is there setup that's common everywhere?**

The Safety Cases API, which lists, reads, and responds to the Safety Cases that Anthropic sends you, is in beta on three platforms:

- Claude API
- Claude Platform on AWS
- Claude Models on Google Cloud (Anthropic managed)

Two requirements are identical on all three. First, the Compliance API must be turned on, since the Safety Cases API is part of it. Second, each request must carry the `anthropic-version` header. Credentials, permissions, and base URLs differ by platform, so plan to configure those separately for AWS and for Google Cloud.